`partner-api-mcp.monta.app` is the address that Claude connects to when it works with Monta's EV charging platform through the Claude marketplace plugin. The component making that connection is a connector called Monta API. It ships as part of the Monta plugin, alongside that plugin's skills and slash commands, and the plugin needs Monta API credentials from Monta Hub.